Skipped searches, early stops and omitted checks in a long agent prompt are more likely when Claude Haiku 5.5 runs at its lowest effort setting. The same setting gives the fastest responses at the smallest cost, which makes it a good match for simple high-volume requests, brief tool tasks and chat. That setting is `low`, passed as the value of `output_config.effort` in a Messages API request.